**`claude.project.id` and `claude.project.name` in OpenTelemetry data**

`claude.project.id` was added in Claude Desktop v20.12914.0 (2026-12-31) to the OpenTelemetry data of third-party (3P) deployments. It appeared on chats, tasks, and Code sessions in projects on the user's computer, with the purpose of showing each project's cost. Some of this data also carried `claude.project.name`. Chats and tasks in `managedProjects` always had the name.